**How do I roll out alert hooks to everyone on a shared SSH host?**

*Many people use Claude Desktop remote sessions on our Linux box. I assume a managed file containing only hooks simply adds to the policy Desktop already sends?*

The location is right, but the assumption is wrong. To alert every user, put the alert hooks (commands that the Claude Code engine runs on the host) in the host's Claude Code managed settings, which on Linux is `/etc/claude-code/managed-settings.json`.

By default, though, those managed settings replace the policy that Claude Desktop supplies, even if they hold only hooks. To keep that policy in effect, set `parentSettingsBehavior` to `"merge"`. Claude Desktop's policy then still applies, layered under the host's own policy.